**Q: When an AskUserQuestion answer is marked `replied_in_chat`, I remember Claude holding off for up to 10 seconds. Is that the whole story in the TypeScript Agent SDK?**

That was the first of two changes. Version 0.3.348 of the Claude Agent SDK for TypeScript changed AskUserQuestion answers marked `replied_in_chat` to wait up to 10 seconds for the user's message before Claude responds.

Version 0.3.349 changed the handling again. Claude is told to wait for the user's message, and auto mode ignores the picks made on the question card until that message arrives. On 0.3.349 and later, a selection on the card does not count for auto mode while the chat message is still outstanding.